Gareth runs a bakery and was asking Claude to scale a brioche recipe for a wholesale order when the reply failed with: "Due to unexpected capacity constraints, Claude is unable to respond to your message. Please try again soon." He wondered if Claude was down or if he had used up his plan.

The message describes neither. It signals a capacity constraint, which happens when Claude's infrastructure is under high demand system-wide. A capacity constraint is not an outage: the system is functioning normally while managing heavy demand across all users.

The condition is temporary, and the advice is to try again in a few minutes. Gareth can weigh out his flour, come back to the chat shortly, and send the brioche question a second time.